**I'm deep in a long conversation and my AWS token just died. Do I really have to quit Claude Code and start over to sign in again?**

You don't, provided the session is interactive and `awsAuthRefresh` (the setting that names your AWS credential refresh command) is set. From inside Claude Code:

1. Run `/login`.
2. Choose **3rd-party platform**.
3. Under **Using 3rd-party platforms**, select **Claude Platform on AWS · refresh credentials**.

This runs the same command that the `AWS credentials expired or invalid` message names, such as `aws sso login --profile myprofile`, with no restart. Running that command in another terminal is the alternative. These steps don't apply when the hint says credentials are managed by this environment; in that case retry or contact your administrator.